Should a purchasing agent remember what happened with yesterday's supplier when it talks to today's? A procurement lead at a furniture maker has to decide before her team starts building.

Curative, the employer health insurer, runs agents both ways and recommends keeping each run isolated. A run of Gwen, its provider-contracting agent built mostly on Claude Opus, sees one provider and keeps no memory across deals, so nothing from other deals influences it.

Brad, Curative's Opus-based sales agent, which helps sell the plan to employers mainly through brokers, does keep memories. Curative says this works but needs care. CEO Fred Turner described the danger: "You can end up making notes that are wrong and then get into these doom loops, where it has a bad memory that can never be cleared." The procurement lead therefore has Gwen's pattern of one counterparty per run, or Brad's memories with that risk attached.